**What a Claude Haiku 5.5 sub-agent returns for one earnings PDF**

The Claude Cookbook recipe "Using Haiku as a sub-agent" (published March 13, 2024) splits a financial analysis into two jobs. Claude Haiku 5.5 (`claude-haiku-5-5`) extracts information, and Claude Opus 5.5 answers the user's question and creates a matplotlib graph to go with the answer. A sub-agent here is one Haiku call that handles one document. It receives a single Apple earnings PDF as base64-encoded PNG page images, along with an extraction prompt, and writes a Markdown report.

That report is organized under numbered headings. The Q4 FY23 sample has six:

1. Document Identification
2. Total Net Sales for the Quarter
3. Net Sales by Category
4. Net Sales by Reportable Segment
5. Key Contributors to Changes in Net Sales
6. Supplementary Context

Numbers appear in Markdown tables that follow the layout the prompt requested: a label column (metric, category or segment), the current period, the prior-year period, $ Change and % Change. Claude Haiku 5.5 kept units and period labels in the sample, and it put decreases in parentheses:

| Geographic Segment | Q4 FY23 | Q4 FY22 | $ Change | % Change |
|---|---|---|---|---|
| Americas | $40,115 million | $39,808 million | $307 million | 0.8% |
| Japan | $5,505 million | $5,700 million | $(195) million | (3.4%) |

The sample reports also go beyond the three-month quarter. The Q4 sub-agent added tables comparing full fiscal year 2023 with 2022, such as total net sales of $383,285 million against $394,328 million. The Q3 sub-agent added nine-month year-to-date tables, where total net sales were $293,787 million against $304,182 million.